Every request to a travel agency's itinerary MCP server comes back as a 503. The containers are up, and the developer remembers shortening one container's command to `tunnel run` while tidying the compose file.

That edit removed the forwarding target. He deployed MCP tunnels on Claude Platform (research preview) with the manual Docker Compose flow, without programmatic access. No ingress rules are pushed in that flow, so the cloudflared container learns where to send traffic only from its `--url` flag. Lacking it, cloudflared has no route for incoming requests and answers each one with a 503. The `cloudflared` service needs these lines:

```yaml
command: tunnel --no-autoupdate run --url http://localhost:8080
environment:
  - TUNNEL_TOKEN
network_mode: "service:mcp-proxy"
```

The URL points at the proxy, reachable on `localhost` through the shared network namespace. `TUNNEL_TOKEN` comes from the host environment, so export it before `docker compose up -d`.